**Q: I'm drafting a pull request template for the Agent Skills our team writes for Claude. Does Anthropic group its review items in a way I can copy?**

Yes. Anthropic's checklist for verifying an Agent Skill before sharing it has three parts, which work well as template headings:

- **Core quality:** a specific description, a `SKILL.md` body under 500 lines, sensible file structure, consistent terminology, concrete examples and clear workflow steps.
- **Code and scripts:** explicit error handling, required packages listed and verified as available, forward-slash paths, justified values, documented scripts, and validation for critical operations.
- **Testing:** at least three evaluations, runs on Haiku, Sonnet and Opus, real usage scenarios, and team feedback if applicable.

`SKILL.md` is the Skill's main file, holding its YAML frontmatter and instructions.